**Design note: a strict model gateway in front of self-hosted Claude Managed Agents 0.20.0**

*Situation.* A deployment is moving from release 0.16.0 to 0.20.0. Its model calls pass through an `anthropic-messages` model gateway that rejects streaming, web tools, and unknown headers. The server exports traces and defines custom headers in `inference.headers`.

*Streaming.* Model calls from the new release can fail against a gateway that won't stream. We set `inference.gateway.streaming` to `false`.

*Web tools.* Because the gateway rejects them, we delete every `web_tools` setting. Agents then fall into two groups. Those that name a web tool and leave it on are refused by the server, so the problem is visible. All others lose the tools without any error, so their owners need to hear about it from us.

*Trace headers.* With trace export on, 0.20.0 passes along the caller's `tracestate` header together with `traceparent`, which differs from 0.18.0. Our gateway rejects headers it doesn't know, so we allow `tracestate` there. Any MCP server with the same strictness needs the same allowance.

*Custom header names.* Release 0.20.0 converts underscores in `inference.headers` names to hyphens, and it won't start if a name is reserved or appears twice. Our list contains `x_api_key`. After conversion that is `x-api-key`, a reserved name, so we delete the entry. We also check for pairs of names whose only difference is `_` versus `-`, and keep one from each pair.